**I want Claude's photo analysis on my iPhone Lock Screen, but the spots at the bottom are already taken. What now?**

You swap one out. On iOS 18 and above, Claude for iOS offers the "Analyze Photo with Claude" control, which sends images to Claude for analysis. Touch and hold the Lock Screen until the customization screen shows, tap "Customize", and choose the lock screen to change. Remove one of the bottom controls with the Remove button (minus sign), then tap the Add button (plus sign) to open the controls gallery. Scroll or search for "Analyze Photo with Claude", tap it, and tap "Done". You can then reach the control without unlocking the phone or opening the Claude app first.